Automatic key generation on a self-hosted Claude Managed Agents server happens with the `memory` store. If you supply no server API key there, the server makes one, writes it to a file, and records that file's path in the log. PostgreSQL deployments (`store.backend: postgres`) must instead provide the key themselves, unless they have set `auth.refuse_server_api_key` to `true`. The setting involved is `server.api_key`. Since credentials stay out of the settings file, pass it through the `CMA_SERVER__API_KEY` environment variable.